**Troubleshooting: Multi-Tool Conversations with Claude in Python**

These entries apply to applications that call Claude on Google Cloud's Vertex AI with the `anthropic` Python package and offer Claude several tools, meaning functions that the application runs at Claude's request.

**The application runs one tool and the user never gets an answer.**
The code probably handles a single round of tool use and stops. One user question can require several tools called in sequence, so Claude's next response may be another tool request instead of the answer. Handling that chain automatically is the application's job. Replace the single round with a conversation loop that continues for as long as Claude is requesting tools. On each iteration, treat a response without a tool request as the final answer and exit; otherwise run the tool and repeat.

**The loop cannot tell whether a tool was requested.**
Check what the `chat` helper, the function wrapping the API call, returns. If it returns just the text, the rest of the response is gone before the loop can inspect it. End the helper with the full message so that nothing Claude provided is lost:

```python
message = client.messages.create(**params)
return message
```

**After that change, there is no plain string to show the user.**
This is expected, since `chat` now returns a message object. Pull the text out only at the point of display:

```python
def text_from_message(message):
    return "\n".join(
        [block.text for block in message.content if block.type == "text"]
    )
```

The helper walks through `message.content`, keeps every block whose `type` is `"text"`, and joins their text with newline characters. Pass it the final response once Claude has stopped asking for tools.